Making an Agent Skill (a package of instructions and resources for Claude) available to a Messages API call takes two things. Skills run inside the container that belongs to the code execution tool, so that tool has to be part of the request. The request also has to name each Skill by its `type` and its `skill_id`, and those entries go in `container.skills`.